Suppose a turn from Claude holds four browser calls: `navigate`, `read_page`, `type` and `screenshot`. Your code runs them first to last, and the following `user` message must contain four results, one for each call. Sending only three gets that request rejected by the Claude API. All four are `tool_result` blocks, and each repeats `"toolset_name": "browser"`. These rules govern manual handling of the browser use tool, `browser_toolset_20260801`.